**I figured I'd put my server's hostname in `_meta.ui.domain` for my MCP App. Is that what Claude expects?**

Claude expects a value derived from your server URL, not the hostname. For an MCP App (interactive UI that your MCP server renders in a Claude conversation), `_meta.ui.domain` names the sandbox origin the app is served from. To build it, take the SHA-256 of your MCP server URL, keep the first 32 hex characters, and append `.claudemcpcontent.com`. The server URL `https://example.com/mcp` gives:

```text
c3d80a4ed901ee05b21755a88273b4a4.claudemcpcontent.com
```

This format is specific to Claude, because each host that supports MCP Apps defines its own. If Claude shows an error instead of your app once the value is set, check the Troubleshoot MCP Apps page in the Claude docs.